**Keeping a conversation alive through a container restart**

After two turns on session `demo-1`, the "Hosting your agent" cookbook restarts its container and asks the Python Claude Agent SDK agent, running `claude-sonnet-4-6`, to summarize the discussion. The summary covered both earlier turns. The conversation survived because the directory where sessions are stored, `/data`, was preserved across the restart. What preserves it is the docker-compose volume mount of `./sessions` at `/data`. The restart command was:

```bash
cd hosting/docker && docker compose restart
```